**Following one spreadsheet through evaluation**

In Claude Managed Agents, an outcome (a beta feature) pairs a task with a rubric, a markdown document of scoring criteria, and a grader evaluates what the agent produces. Consider an agent asked to build a discounted cash flow model under a rubric that contains these lines:

- COGS and operating expenses are modeled separately
- Terminal growth rate does not exceed long-term GDP growth
- All figures are in a single .xlsx file with clearly labeled sheets

Two of the lines concern the substance of the model, and the last concerns the format in which it is delivered. A rubric can hold either kind.

Imagine that the first attempt separates the costs and uses a modest growth rate, but spreads its figures across two workbooks. The grader scores each criterion independently, so the two content lines can pass while the format line fails. It returns an explanation that summarizes those passes and failures, and the agent receives the explanation as feedback for its next iteration. Once a revision meets every line, the explanation instead confirms that the artifact satisfies the rubric.

Independent scoring is also the reason wording matters. Had the third line read "The data looks good," the evaluation would be noisy. A criterion in the style of "The CSV contains a price column with numeric values" is explicit enough to grade.

The rubric can be delivered in two forms on the `user.define_outcome` event. For inline markdown, use `{"type": "text", "content": RUBRIC}`, with `RUBRIC` holding the text. To apply the same criteria across sessions, upload the file through the Files API and use `{"type": "file", "file_id": rubric.id}`, where `rubric` is the upload result.